**The preserved-thinking self-test printed `NOT WIRED`. Nothing was dropped, so isn't that good news?**

It's a failure, and you should stop there. The self-test in `drop_block_probe.py` deliberately edits the first user message and then replays a thinking block, so a working check on a preserved-thinking model such as Claude Fable 5.2 has to report a drop. When the edited replay returns with no drop, the probe prints `NOT WIRED` and exits with status 1. It means the Claude API's prefix check, which compares the block's signature against the conversation you sent, is not running for that request. Any break counts you gathered afterwards would be meaningless, so find the cause and get a passing self-test before measuring.